Fixing only the stopped session leaves new sessions without the fix when a web search or web fetch setting in Claude Managed Agents has turned invalid. The correction therefore belongs in two places. The idle session that reported `session.error` gets it through an update of the session's tools, and future sessions get it through an update of the agent. Because the failed tool initialization is not retried, the last step after both updates is sending a fresh `user.message`.